**What should I actually write to tell Claude Opus 5 when to use subagents?**

*I'm new to multi-agent setups and would love wording I can paste in.*

A subagent is a helper agent that the main model launches for part of a job. Claude Opus 5 delegates more readily than prior models, so spell out when it is warranted. This instruction reserves delegation for large parallel work, rules it out for quick jobs and self-checks, and prefers one helper over many:

```text
Delegate to a subagent only for large tasks that are genuinely independent and parallelizable, such as a wide multi-file investigation. Do not delegate work you can finish yourself in a handful of tool calls, and do not use subagents to verify or double-check your own work. If one subagent can complete the task, use one rather than several, and keep spawn counts low.
```